**Q: What comes in the Wingspan plugin for Claude besides the connector?**

Eight named components come with the Wingspan connector:

- `checking-payments` looks up what is owed and what happened to a payment.
- `connect` checks the connection and reports who it is signed in as.
- `creating-draft-payables` creates draft payment obligations, with nothing paid.
- `finding-contractors` finds, filters and inspects contractors.
- `onboarding-contractors` adds contractors, assigns them to an existing engagement and sends invites.
- `outstanding` lists contractors who have one named onboarding requirement outstanding.
- `troubleshooting-connection` diagnoses connection and permission problems.
- `using-wingspan-tools` holds the shared rules that every Wingspan tool call follows.

The plugin is listed in the Claude marketplace.